**We have an old environment on the Claude platform that the team shouldn't use anymore. If I archive it, that stops people from starting new sessions on it, correct?**

Correct. In the Claude platform's beta Environments API, an archived environment cannot be used to create new sessions. You archive one by ID with a POST request to the environment's `archive` path:

```
POST /v1/environments/{environment_id}/archive
```

Replace `{environment_id}` with the ID of the environment you are retiring. The endpoint is named Archive Environment, and it is separate from Delete Environment, which uses `DELETE /v1/environments/{environment_id}`.